Comparing a client's estate plan with how accounts are actually titled and who the beneficiaries are is the job of `/estate-and-tax-brief`, which adds a look back at the prior tax year and, optionally, follow-up tasks in the CRM. Seeing a household's alternative investments in proportion to its liquid book, in a form ready for a meeting, is the job of `/alts-brief`. Both skills ship in Claude for Financial Advisors, Anthropic's plugin for Claude Cowork.